**Fill in the blanks: configuration recall for a local MCP tunnel**

MCP tunnels (research preview on Claude Platform) connect Claude to a private MCP server through two containers, a proxy and cloudflared. Complete each item from the quickstart's Docker Compose setup, then check the answers.

1. The certificate authority (CA) is valid for ____ days and has the subject ____.
2. How many `-addext` flags does the CA command carry?
3. The extension file `data/tls.ext` covers the tunnel domain and ____.
4. Name the four top-level keys of `config/mcp-proxy.yaml`.
5. cloudflared's `--url` uses port ____, and its `network_mode` is ____.

**Answers**

1 and 2. The values are 3650 and `/CN=mcp-tunnel-ca`, and there are three flags. One command writes both the key and the certificate (bash form):

```bash
openssl req -x509 -newkey rsa:2048 -nodes \
  -keyout data/ca.key -out data/ca.crt \
  -days 3650 -subj "/CN=mcp-tunnel-ca" \
  -addext "basicConstraints=critical,CA:TRUE" \
  -addext "keyUsage=critical,keyCertSign,cRLSign" \
  -addext "subjectKeyIdentifier=hash"
```

3. It also covers the wildcard of that domain. The file's three lines are `subjectAltName = DNS:${TUNNEL_DOMAIN},DNS:*.${TUNNEL_DOMAIN}`, `authorityKeyIdentifier = keyid,issuer` and `extendedKeyUsage = serverAuth`, where `TUNNEL_DOMAIN` holds the tunnel's domain.

4. The keys are `listen_addr` (`":8080"`), `tunnel_domain` (the tunnel's domain), `tls` (`cert_file: /data/tls.crt` and `key_file: /data/tls.key`) and `routes` (`echo: http://hello-mcp:9000`). The file reaches the `mcp-proxy` container as a read-only mount at `/etc/mcp-gateway/config.yaml`.

5. The port is 8080, the same as the proxy's `listen_addr`, and the mode is `"service:mcp-proxy"`. The full command is `tunnel --no-autoupdate run --url http://localhost:8080`.